**What does a single vault credential look like when the Claude API lists it? I need to know which fields I can show in an admin table.**

In the example response for the beta List Credentials endpoint (`GET /v1/vaults/{vault_id}/credentials`), a credential has nine fields: `id`, `type`, `vault_id`, `display_name`, `auth`, `metadata`, `created_at`, `updated_at` and `archived_at`.

```json
{
  "id": "vcrd_011CZkZEMt8gZan2iYPQfSkw",
  "archived_at": null,
  "auth": {
    "mcp_server_url": "https://example-server.modelcontextprotocol.io/sse",
    "type": "static_bearer"
  },
  "created_at": "2026-03-15T10:00:00Z",
  "metadata": {
    "environment": "production"
  },
  "type": "vault_credential",
  "updated_at": "2026-03-15T10:00:00Z",
  "vault_id": "vlt_011CZkZDLs7fYzm1hXNPeRjv",
  "display_name": "Example credential"
}
```

Here the object's `type` is `"vault_credential"`, `metadata` carries an `environment` key set to `"production"`, and `archived_at` is null. These objects arrive inside the response's `data` array.